Overnight, an agent works through a charity's donor database, merging duplicate records one tool call after another. The developer wants it to know how much it may spend on the job, and has been appending a homemade "tokens left" note to each turn since moving the agent from Claude Haiku 4.5 to Claude Haiku 5.5.

One change between the models is relevant here: context awareness tags aren't injected on Claude Haiku 5.5. An agent design that counted on those tags being present can't depend on them with this model.

Task budgets are the Claude Platform feature for this need. They give the model an explicit budget for an agentic loop, meaning a repeated cycle of model turns and tool calls like the merge job. The developer can set a task budget in place of the homemade note. Task budgets are in beta.